While debugging a deployment script, a systems administrator named Marcus watches Claude change into a log folder elsewhere on the machine. The next command runs back in the project folder, and the earlier tool result ends with a line about the shell being reset. He suspects a crash.

Nothing crashed; this is the default behavior of Claude Code's Bash tool. When a command that runs `cd` ends outside the project directory and outside any additional working directories, Claude Code resets to the project directory and appends this text to the tool result:

```
Shell cwd was reset to <dir>
```

In the main session, a directory change carries over only if the command ends inside the project directory or an additional working directory, exited 0, and wasn't left running in the background.